A product manager installed a teammate's Claude Code mod that recolors the Code tab in Claude Desktop. She likes the cream background, but the blue tint on the title bar of her separate session window bothers her, and she doesn't want to edit JavaScript.

No code change is needed. The tint comes from a color named `bg-title-bar` that the mod adds to its light and dark colors, and the user can override it. In the window's title bar, she clicks the **Window options** button and chooses a different color, or no color at all.

A mod's title bar tint applies to a session opened in its own window. It requires Claude Desktop v19.28495.1 or later, or v19.56994.1 or later with a third-party provider.